**Q: Renaming an exported type in the Anthropic Python SDK is fine as long as I update every internal reference, isn't it?**

Updating internal references isn't enough. The CLAUDE.md contributor guide of anthropics/anthropic-sdk-python says not to remove or rename an exported symbol, because users import it by name and their import would fail. When something is renamed, the old name stays as an alias of the new one. The file `types/web_search_tool_20250305_param.py` has an example:

```python
UserLocation = UserLocationParam
```

Here `UserLocationParam` is the new name and `UserLocation` is the old one. With the alias in place, code that imports the old name keeps working.